For `self-hosted-runner doctor` to tail a Claude Code self-hosted runner's logs locally, the runner has to be writing them to a file, which it doesn't do by default. Set `SELF_HOSTED_RUNNER_LOG_FILE` or pass `--log-file` to get a copy in a file created with `0600` permissions, while output continues on stdout and stderr. Runners belong to self-hosted environments, a public beta on the Team and Enterprise plans that executes Claude Code cloud sessions on your machines.

```bash
export SELF_HOSTED_RUNNER_LOG_FILE=/var/log/claude-runner.log
```